# Design note: latency choices for a claims agent on the Claude API

An insurance claims agent handles two kinds of work: yearly reports over paginated data, and single-claim decisions. The figures below come from the November 2026 Claude Cookbook latency notebook, measured with Opus 5.5 at medium effort.

**Reports use programmatic tool calling.** Here Claude writes a script that calls the tool from a code execution container. Jobs ending in a count, filter or sum gain the most, as code handles those better than the model. Expect the time to shift between phases. In the notebook's payout demo, fetching rose from 17.3s to 26.8s because writing the script is part of those requests, while answering fell from 29.6s to 9.2s because the model merely reported a total the script had printed. The Python loop must send `container=m.container.id` on the next request whenever a response `m` has `m.container`; a paused script resumes nowhere but its own container.

**Claim lookups stay as direct calls.** They involve a few calls with small results, the reason the notebook kept programmatic tool calling out of the final sweep for its desk agent.

**Hard decisions use structured outputs plus effort.** Prompting for a brief reply also trims the reasoning behind it. Where deep reasoning must end in a short answer, a JSON schema in `output_config.format` fixes the answer's shape and the effort setting governs the amount of thinking.

**Narration between tool calls is a lever to test.** The candidate system prompt text is: "Write no text outside your tool calls: no plans, notes, summaries or explanations. Nobody reads that text, and the customer waits while you write it." It produced no significant p50 or p90 latency change for Opus 5.5 in the notebook. Accuracy needs checking per model, because commentary can keep long-horizon tasks on track.